A newsroom's data engineer maintains a Claude Managed Agents agent that looks things up on the web. An editor asks whether the agent may follow links that appear in its search results, or in pages that it has already fetched.

She can check with the Anthropic Terraform provider, which is in public beta. Its `anthropic_beta_agent` data source retrieves the agent and exposes this read-only attribute:

```text
tools.agent_toolset_20260401.configs.web_fetch.url_sources.server_tool_results
```

`server_tool_results` says which of the web_search and web_fetch tools' results contribute URLs that may be fetched. Those two tools are the ones that it covers; custom tools' results fall under the sibling attribute `client_tool_results`. When `server_tool_results` is not set, it is null, which allows both. A null value would tell the editor that URLs from web_search results and from web_fetch results may be fetched.